**Where to browse verified and community integrations for Claude**

If you want to see which services Claude can be linked to, there is one place that shows verified integrations as well as community integrations. You can browse through them, find a connector (an integration between Claude and a service) for the service you use, and connect it. That place is the Connectors directory in claude.ai, the same directory where you would select Gmail to connect it.